Tracking forty parcels takes a freight company's Claude API agent a long time, and the trace shows why. The tracking tool accepts one shipment number, and the history tool returns a handful of scan events per page, so the agent goes back to the model over and over.

In a multi-turn agent, the number of model calls is often the dominant part of the wait, because each call pays its own time to first token. The fix lies in the tool design: return more per call. The tracking tool can accept several IDs at once, and the history tool can serve bigger pages, so a heavy task finishes in fewer calls.

Larger results are not free. They add input tokens and make the context grow, so the developer balances page and batch size against those two costs.